Two side effects deserve a check before an administrator deploys a key that keeps plugin hooks off the hosts of Claude Desktop SSH remote sessions. First, Claude Desktop's policy, sandbox included, can be replaced when new Claude Code managed settings arrive. Second, the organization's own hooks may stop: those in the managed settings of a device or host no longer run once one particular key is set on that machine. The key with that effect is `disableAllHooks`.